**I set "Switch models when a message is flagged" to "Ask each time" in Claude Code. What does a subagent do when that setting comes into play?**

It stops. Claude Code 2.1.318 changed subagents to stop instead of switching models when "Switch models when a message is flagged" is set to "Ask each time". Under that value, then, a subagent does not move to another model and carry on. The change in 2.1.318 is tied to that particular value and to subagents. The changelog entry does not describe any change for other values of the setting or for the main session.